The oncall channel (also called the monitoring channel) and the incident channel are the two kinds of Slack channel that matter to Anthropic's claude-tag-oncall plugin. The first is a team's standing channel, where its alerts land and the rotation talks day to day; a workspace usually has several, one per team or rotation. The second is short-lived and opened per incident, or it is a shared alerts feed, and nothing is set up there by hand.